**We fixed a typo in one tool description and deployed. Could that really affect chats that were already open?**

It can. `tools` comes before all of the thinking in a conversation, so on Claude models with preserved thinking, such as Claude Haiku 5.5 or Claude Opus 5.6, one reworded sentence invalidates that thinking. A release that alters `system` or `tools` is an edit to every running conversation that receives the new values. Even the patch that makes your code append-only can have this effect.

Give the updated `system` and `tools` to new conversations. Running ones keep the values from their last successful request.

Safety changes are the exception and must reach running conversations too. Append a system message carrying the new instruction, or one carrying a `tool_removal` block, which needs the beta header for your case.